# Q&A: Claude Code versions and the Read and Monitor tools (Python Agent SDK)

**Which Claude Code version does a WebSocket watch need?**
Version v2.1.195 or later. The `Monitor` tool, which delivers background events to Claude, opens a WebSocket through its `ws` input and emits an event for every text frame. The input has this shape:

```python
{"url": str, "protocols": list[str] | None}
```

**What does a `Read` call take as input?**
It takes `file_path`, the absolute path to the file. Two optional integers restrict the range: `offset`, the line number where reading starts, and `limit`, the number of lines.

**How does code know which kind of `Read` result it received?**
It checks the `type` key, because the shape follows what Claude read. The values are `"text"`, `"image"`, `"notebook"`, `"pdf"` and `"parts"`. A sixth value, `"file_unchanged"`, belongs to versions before v2.1.317.

**Why did a `Read` result on an older version have no content?**
Before Claude Code v2.1.317, the tool did not repeat the content of a file that had not changed since Claude last read it in the same session. It returned the path alone inside `file`:

```python
{
    "type": "file_unchanged",
    "file": {"filePath": str},
    "source": "seeded" | None,
}
```

**Claude never called `Read` on that file before. How could it be "unchanged"?**
The earlier copy could come from startup. When it was a CLAUDE.md or memory file loaded as the session began, and not the product of a Read call, the `source` key was present with the value `"seeded"`. Python code that supports versions before v2.1.317 should handle this shape and avoid looking for `content` in it.